Keeping a Zoom Cobrowse session going from one browser tab to another is possible, though it is conditional. Continuation depends on correct configuration and on the browser's constraints being satisfied. This guidance comes from the "Multi-Tab Persistence" example in the cobrowse-sdk skill, part of the partner-built Zoom plugin for planning, building, and debugging Zoom integrations, which is published in the GitHub repository anthropics/knowledge-work-plugins.